`user.message` fits three kinds of scheduled run in Claude Managed Agents (beta): a conversational run, a run with no checkable output, and a run whose work is changing records in outside systems, such as filing, escalating or closing tickets. The third kind leaves no artifact for the outcome grader to score. The event is placed in the deployment's `initial_events`:

```json
{"type": "user.message", "content": [{"type": "text", "text": "Escalate the overdue tickets."}]}
```

Runs that produce a report, dataset or PR start with `user.define_outcome` instead.